A customer-managed encryption key (CMEK) for Claude is provisioned by the organization in a cloud key service that the organization owns. Three services are supported: AWS KMS, Google Cloud KMS, and Azure Key Vault. Once the key exists there, Anthropic uses it to encrypt certain data in Claude. The feature is optional and is open to eligible organizations on Enterprise plans and the Claude Platform, with a setup guide available for each cloud provider.